Dmitri, the finance partner for a support department, is drafting a budget. The team expects about a hundred live screen-guidance sessions a day, roughly ten minutes each, and he wants a ballpark daily figure before asking anyone for a quote.

That volume matches a worked estimate in the customer support co-browsing guide of the partner-built Zoom plugin (anthropics/knowledge-work-plugins on GitHub). The guide covers the Zoom Cobrowse SDK, which lets agents view and assist customers' browsers in real time and is paid per cobrowse minute. Its arithmetic is 100 sessions per day × 10 minutes on average = 1,000 minutes per day, which it estimates at roughly $30-50 per day, depending on the plan.

Dmitri enters the range as the guide's estimate and not as a quoted price. The guide points to zoom.us/pricing/sdk for Zoom's pricing and notes that SDK Universal Credits are required.